**Can one Claude API credential cover both our ZDR workspace and our 30-day workspace if I just name the workspace in each request?**

That approach belongs to other platforms. On Claude Platform on AWS and Claude Models on Google Cloud (Anthropic managed), each request names its workspace. On the Claude API, a workload needs a credential for each workspace that it uses, such as a service account's federated token.

When a workload serves both end customers who are eligible for zero data retention (ZDR) and those who aren't, have it choose each request's workspace from your eligibility results. Also check which resources are scoped to a workspace, because a workload that changes workspaces can't reach some resources from its old one.